Opening a matter in Anthropic's claude-for-legal product-legal plugin means recording any ways it departs from the practice playbook, for example "client requires 24-month LoL cap not 12". Alongside those overrides, Claude is told to ask for 2–5 sentences of key facts, the matter type, a confidentiality level and the slugs of connected matters. It also asks who the client is, meaning the represented party or, for in-house work, the internal business unit, and for one or more counterparties. These questions make up the intake interview of `/product-legal:matter-workspace new <slug>`.